A finance manager at a nonprofit spends her week hopping between spreadsheets, the bookkeeping system and the staff records tool. She would like to know whether another nonprofit has tied such tools together without buying a separate product for each job.

RAINN, the Rape, Abuse & Incest National Network, runs much of its operations on Claude, beyond its engineering work. Asked by Anthropic what made Claude the right fit across the whole organization, CTO William Bondurant answered, "Claude is our connector." He said it enables RAINN to run one suite instead of a stack of separate solutions, integrated with the applications the organization already uses. His finance example matches this manager's question closely: RAINN's finance team works inside Excel, with connectors that Claude provides to RAINN's accounting and personnel management tools.